**Turns and calls have separate lifetimes: async tools on the Claude Messages API**

With async tools, an application answers a slow call with a `tool_result` whose `status` is `"running"` and sends another result for that call later, called a late result. The call can therefore outlast the turn in which Claude made it. Claude might report on a finished lint check while a test run continues, or it might answer the user. Such a response has `stop_reason: "end_turn"` and contains no tool call. It is a normal point in the conversation, and the work remains open.

The next move belongs to the application. Claude didn't call the `wait` tool, so no wait call needs an answer. The application waits until a running call has a result and sends a `user` message with the late results, after which Claude may call tools or end the turn once more. Although this message has the `user` role, it must not be counted as the user's approval of a risky call.

The user may write during the wait. If no result is ready, the user's message goes out as usual and the call stays running. If one is ready, it is placed ahead of the user's text in the same message. Claude Haiku 5.5 is the exception: it disregards a late result more often when user text accompanies it, so the result is sent alone and the text follows Claude's response.

The turn-ending response sometimes has no `content` blocks. The API tolerates such a response in `messages` with a late result after it, yet Claude might then call `wait` without reporting the result. The application should omit the empty response.